**Text block and ToolUse block in a Claude assistant message**

The text block and the ToolUse block are the two items typically found in a multi-block assistant message, the kind of reply that Claude's Messages API can return when Claude uses a tool. The text block is human-readable and explains what Claude is doing, for example "I can help you find out the current time. Let me find that information for you". The ToolUse block is addressed to the developer's code: it says which tool to call and what parameters to use. The Claude Academy course on Claude with Google Cloud's Vertex AI teaches both.